A head of engineering notices that a handful of people on his staff get excellent results from AI agents while their tricks never reach anyone else. Asked by Anthropic for advice to teams working with frontier models, Bradley Axen, Head of AI Capabilities at Block, addressed this gap in an interview published October 8, 2026. Block, he said, has thousands of people working with AI, each learning what works for them as individuals and improving the systems around them. In his view, organizational maturity arrives when all that context and organizational knowledge "is remembered at a system level, not an individual level." Block's stated goal is to document what people learn and place it in a system from which everyone benefits.